`fine-grained-tool-streaming-2025-05-14` is a beta header that should be replaced when Messages API code migrates from Claude Opus 4.5 or Claude Opus 4.1 to Claude Opus 5.6. Take the header out of the request, then add `eager_input_streaming: true` to every user-defined tool that needs fine-grained streaming. The setting is made on the individual tools and not once through a header.